Executors at version 4.6 extend the advisor list shared by Claude Sonnet 5 and Claude Haiku 5.5 in the Claude API's advisor tool (beta). An executor does the task, and an advisor is the model it consults. Claude Opus 4.6 accepts all 15 advisors on that shared list, including `claude-haiku-5-5` and `claude-sonnet-5`, and adds `claude-opus-4-6` for a total of 16. Claude Sonnet 4.6 accepts all 16 and adds `claude-sonnet-4-6`, which makes 17.